**When to truncate a huge command output**

The right moment is before the output is ever sent. A log cut to size up front enters the history in its final form, whereas the same cut made by the client several turns later alters a sent message. On Claude API models with preserved thinking, such as Claude Fable 5.1 or Opus 5.5, that alteration costs the reasoning after it. Documents and images follow the same timing. If context fills up later, let the server trim: compaction and context editing, which clears tool results or thinking, are exempt. The up-front step is called sizing at ingestion.